A food-truck ordering assistant retries a request whenever a script call comes back with no output, and the retries always coincide with Claude asking for the truck's inventory through the developer's own lookup function.

Nothing has failed. The lookup is a client tool, meaning the application runs it and reports back. The script runs through the code execution tool, Anthropic's sandboxed container for Bash commands and file operations. When Claude calls a client tool alongside code execution, the Claude API returns the code execution call by itself, without its result.

The result comes in a later response, after the application sends back the `tool_result` blocks for its client tools. The handler should therefore drop the retry, run the inventory lookup, return its `tool_result`, and look for the code execution result afterward. For a Bash command, that is a `bash_code_execution_tool_result` block whose `tool_use_id` matches the earlier call's `id`.